An administrator of a third-party (3P) Claude Desktop deployment may see provider use from an SSH host while the app is closed. Recurring Code tasks like `/loop` can cause that, and since v6.28899.6 of 2026-11-20 a newly created one may last 30 days at most instead of 7. One key stops them, though it covers every scheduled task and applies only when each session next starts. That key is `scheduledTasksEnabled`, and the value to give it is `false`.